Identifying bypasses and assessing risk in the SSL inspection rules of ZIA (internet access) is one of the audit tasks supported by the Zscaler plugin for Claude. The audit also lists the rules according to four actions: `BLOCK`, `DO_NOT_DECRYPT`, `DO_NOT_INSPECT` and `INSPECT`. The slash command that runs this audit is `/audit-ssl`.